`aws-external-anthropic:CreateAccountRateLimitIncreaseRequest` is the IAM action that lets a principal send the Claude Console's **Request higher limits** form on Claude Platform on AWS; lacking it, the form shows an error at sending time. Its companion, `aws-external-anthropic:ListAccountRateLimitIncreaseRequests`, makes the button visible, and without that action the **Rate limits** page shows **Contact sales** with no error message. IAM checks apply because the feature goes through the AWS gateway.